**`defer_loading: true` in an append-only tool revision**

`defer_loading: true` is part of the strict append-only way to revise a tool under the Claude API beta `mid-conversation-tool-changes-2026-07-01`, for models with preserved thinking such as Claude Fable 5.1. The revision has three steps:

1. Declare the revised tool under a new name with `defer_loading: true`.
2. Announce the new name with `tool_addition`.
3. Withdraw the old name with `tool_removal`.

Where the `inline-tools-2026-09-15` beta is unavailable, freezing the tool's text for the life of the conversation is simpler and is recommended over this sequence.